`chat-privilege-change` is a Zoom Video SDK for Web event whose payload contains `chatPrivilege`, the chat permission level. The chat example in the Zoom plugin for Claude handles it by disabling the chat input and showing "Chat has been disabled by host" when the value is `ChatPrivilege.NoOne`; for any other value it enables the input.

```javascript
client.on('chat-privilege-change', (payload) => {
  const { chatPrivilege } = payload;

  if (chatPrivilege === ChatPrivilege.NoOne) {
    disableChatInput();
    showNotification('Chat has been disabled by host');
  } else {
    enableChatInput();
  }
});
```